**Finance wants to know why a single answer from Claude Sonnet 5.5 is linked to two requests. Is that a retry bug?**

It's expected if your app enabled Resumable Messages, the Claude API beta behind the header `resumption-2026-10-08`. With that feature on, one turn can consist of several requests. The first response pauses, for example at `max_tokens` or the server timeout, and returns a token. A resuming request then continues the same turn, so two requests produce one answer.

For the cost question, Resumable Messages has its own pricing rules, and they set out how the requests of a turn are billed. Give finance those rules as the basis for reconciling the charges, and group the requests by turn in your reports so that the second one isn't mistaken for a retry.